**Q: My coworker and I were chatting about our Claude Code spend, and I said a given task should cost about the same no matter who runs it, since the finished work is identical. Am I right?**

Not according to Anthropic's on-demand webinar "Maximizing Value from Claude Code." Its opening claim is that "the same completed task can cost two very different amounts depending on how you are using Claude Code." An identical result therefore does not mean an identical bill. The webinar looks at the gap by examining what decides the price of a token and what decides how many tokens a session sends. It also covers the few habits and settings that distinguish an efficient session from a wasteful one.